**Briefing: the Get Skill Usage endpoint in the Claude API**

Among the organization analytics endpoints of the Claude API is an operation named Get Skill Usage. Anthropic's API reference documents it on a page titled "Skills", at https://platform.claude.com/docs/en/api/organization/analytics/skills. The operation uses the HTTP method `GET` and this path:

```
GET /v1/organizations/analytics/skills
```

The reference describes its purpose in one sentence: "Get per-skill usage for a given day, with cursor-based pagination." That sentence makes three separate statements about the data.

The first concerns how the data is broken down. Usage is reported per skill, meaning that it is given for each skill individually.

The second concerns time. The usage that Get Skill Usage returns belongs to a given day.

The third concerns delivery. Results are paginated, which means that they are divided into pages, and the pagination is cursor-based. In general API terminology, a cursor is a marker of a position in a list of results, and a client uses it to ask for the results that follow that position.

Taken together, a `GET` request to `/v1/organizations/analytics/skills` yields skill-by-skill usage for one day, and a client moves through that usage by cursor.